A patent attorney is tired of memos in which every sentence is wrapped in qualifiers and the actual findings are hard to locate. She wonders how an AI-drafted first pass on a client's drone controller will read.

The `/ip-legal:fto-triage` skill in Anthropic's claude-for-legal ip-legal plugin sets a tone for its freedom-to-operate triage memos: technically precise and element-by-element. Every flag must be specific to a claim element or a known patent. The skill tells Claude to keep hedging prose out of the body, because the guardrails at the top and bottom of the memo do the scope work and "the analysis does the analysis." The stated goal is that the reader leaves knowing three things: what the triage looked at, what it didn't, and what the next step is.